Consider one eval case in a hillclimb report from the claude-api skill. The variant's three repetitions (reps) score 8, 9 and 7, for a mean of 8, while the reference's reps score 6, 7 and 8, for a mean of 7. Subtracting the reference mean from the variant mean gives a delta of 1 for this case. The same subtraction is repeated for every case that both variants have, and a confidence interval is then computed over the set of deltas. State schema v2 stores this paired comparison as a `PairedDelta`.